# Keeping the old and new `ca.crt` apart on an MCP tunnel

Some MCP tunnel installs in Claude Enterprise run on a server certificate that the organization supplied itself. On Helm, such an install sets `serverCertSecret`. When the certificate authority (CA) behind that certificate has to change, the procedure to follow is "Replace the CA of your server certificate". You complete the preparation first, which includes having OpenSSL 3, an Owner, and room under the tunnel's limit of two CAs. During the work, two different files carry the name `ca.crt`, and each has its own job.

**The old file identifies what will be retired.** It belongs to the CA that signed the `tls.crt` currently deployed. The opening step of the procedure reads its SHA-256 fingerprint from the directory that holds it:

```bash
openssl x509 -in ca.crt -noout -fingerprint -sha256 | cut -d= -f2 | tr -d : | tr A-F a-f
```

The pipeline keeps the value after the equals sign, strips the colons, and lowercases the hexadecimal letters. Record the result, because an Owner later uses it to find the CA to revoke.

**The new file identifies what will be served.** It comes from your own certificate system, where you create a self-signed root CA that meets every one of the tunnel's CA certificate requirements. That CA is dedicated to the tunnel. Its certificate is saved as `ca.crt` too, but in a new directory.

Once an Owner has added the new CA to the tunnel, you renew the server certificate from it on every install. The check of each renewed certificate uses the new `ca.crt`, not the one that you fingerprinted.